Tomás administers his company's Azure environment. Teams are starting to use Claude in Microsoft Foundry, and he wonders whether the controls he already manages are enough to decide who gets in, limit how much they use, and see what is happening, or whether he will need another layer.

That question was on the agenda of Anthropic's webinar "Claude in Microsoft Foundry: control the cost, prove the value," scheduled for November 12, 2026, from 10:00 to 11:00 AM PT. One item was how far an organization's existing Azure controls go for access, usage limits, and visibility. The next was where the Claude apps Gateway fits alongside those controls; the webinar page describes the Gateway as adding per-user identity, dollar caps, and team attribution for developer tools like Claude Code running on Foundry.